**We use Claude Platform on AWS and need Message Batches API limits beyond the Scale tier. Whom do we ask, and is it different from the usual route?**

The starting point is the same page, but the control differs. For Message Batches API limits higher than the Scale tier (4,000 requests per minute and 500,000 batch requests in the processing queue), organizations normally contact sales through the Rate limits page of the Claude Console, at `platform.claude.com/spending/rate-limits`. On Claude Platform on AWS, use **Request higher limits** on that page if you see it. The same option is the route on Claude Models on Google Cloud (Anthropic managed). On both platforms, the page shows **Custom tier** for every organization, whatever its usage tier.